**Q: As I recall, the single-cell-rna-qc skill in Anthropic's bio-research plugin log-transforms both counts and genes, then cuts at 5 MADs. Correct?**

Correct. The skill's scverse QC guidelines recommend 5 MADs (Median Absolute Deviations) on log-transformed count depth, meaning total counts per cell, and 5 MADs on log-transformed gene counts. The guidelines describe the count depth setting as very permissive, so that rare cell populations are retained while extreme outliers such as empty droplets and debris are still caught. The log transform handles the typical right-skewed distribution of count depth and normalizes the distribution of gene counts. Gene-count filtering parallels count filtering and is most informative when the two are combined.